Finding out what buyers and investors are actually reading in shared documents is the purpose of page-level analytics, meaning analytics reported at the level of individual pages. A deal team can look at this information from Claude by asking for it in natural language. The plugin that offers it, according to its listing in the Claude marketplace, is Papermark.